An observatory's outreach team is building a stargazing Q&A page on the Claude API. Its developer works in a coding environment other than Claude Code, and he pastes SDK snippets into the assistant by hand whenever its suggestions seem out of date.

If his environment supports Agent Skills, the pasting can stop. The `claude-api` skill is an open-source Agent Skill that gives Claude up-to-date API reference material, SDK documentation, and best practices for the Messages API and Claude Managed Agents (beta). Claude Code bundles it, but it isn't limited to Claude Code. Any environment that supports Agent Skills can install it from the Anthropic skills repository at https://github.com/anthropics/skills:

```bash
npx skills add https://github.com/anthropics/skills --skill claude-api
```

Once the skill is installed, it activates automatically on Claude API work, and typing `/claude-api` invokes it manually.